Instruction-following, nuanced writing and reliable tool use were the three criteria on which Claude consistently stood out, according to the agent platform Dust; Anthropic's case study reports this without specifying Claude versions. The observation came from comparing models on a product where swapping the model behind an agent is a dropdown choice, with no code to change. To keep that choice simple for users, Dust gives each model, Claude among them, a prompting and context strategy of its own under the interface.